An online tutoring company on Claude Platform on AWS wants a separate workspace for its new math product. The developer plans a single Terraform file that creates the workspace and then works inside it.

With the Anthropic Terraform provider, this takes two configurations. In the first, the `anthropic_workspace` resource creates a workspace in the provider block's `aws_region`:

```hcl
provider "anthropic" {
  platform       = "aws"
  aws_region     = "us-west-2"
  aws_account_id = "123456789012"
  workspace_id   = "wrkspc_01AbCdEf23GhIj"
}

resource "anthropic_workspace" "math" {
  name = "math"
}
```

The ID in this block belongs to a workspace she already has, and the new one lands in `us-west-2`. After applying it, she writes a second configuration and sets `workspace_id` in its provider block to the new workspace's ID. That second configuration is the one that uses the math workspace.